**What's the difference between Claude Design, Claude Slides and Claude Docs?**

Each one produces a different kind of work meant to go in front of other people, and all three are for paid plans. Claude Design makes on-brand visuals and mockups. Claude Slides makes presentations. Claude Docs makes living documents that you write together with Claude and your team. You get them by asking Claude for a design, deck or doc, for instance "Make a one-page visual summary of this launch plan." Afterwards you can edit the result yourself or tell Claude what to change, and then share it by link or export it.